**I'm new to this. Financial documents are full of charts and graphs, so how does BlueFlame AI deal with the parts that aren't plain text?**

BlueFlame AI relies on Claude's vision capabilities, meaning its ability to analyze visual content in addition to text. Anthropic's case study of BlueFlame describes those capabilities as crucial for analyzing financial documents rich with charts and graphs. Vision is named there among the considerations behind BlueFlame's choice of Claude, next to trust, security, consistency and reliability. BlueFlame's clients are lean investment teams that analyze large volumes of unstructured data.